A contractor has been hired to port a client's service to a new language with an AI coding tool, and she does not want to draft instructions for every phase from a blank page.

The `prompts/` directory of Anthropic's Claude Code Migration Kit holds eight paste-ready prompts. They run from 00-feasibility and 00b-judge-setup through 06-post-parity.

She opens Claude Code in the target repo and pastes `prompts/00-feasibility.md` with its placeholders filled. If the client's tests import internals that die with the old language, she runs `prompts/00b-judge-setup.md` to build a portable parity harness, which is run against old and new code so that the results can be diffed. She then works `prompts/01`–`06` in order, one gate at a time, installing `templates/settings.json` before prompt 03.

The kit's README notes that the prompts are reconstructions, generalized and reviewed against real production migrations, not transcripts.